**How to start a prior-model run in Claude for Manufacturing**

These are the opening moves that `adapt-prior-model.md`, a reference file of the Claude for Manufacturing plugin, sets out for Claude when it adapts an existing Fusion model (the "prior model") into a new document.

1. **Follow the connector's rules.** Every call goes through the adapter surface defined in `cad-adapter.md`. That means `run(context)`, `print()` as the only output, `readOnly: true` on every inspection call, each call kept under about 25 seconds, and the Design workspace active.

2. **Have the user open the model.** Fusion offers no file-only path, so the prior model has to be open in the desktop app, and Claude is told to ask the user to open it. Opening it from the hub by script is not verified on this connector and should not be relied on.

3. **Read it without touching it.** Using read-only calls, record the model's name, document reference and version number; its parameters, noting which of them drive geometry (covered in `parametric-check.md`); and its bodies and sketches by name.

4. **Check for unsaved changes.** If there are any, stop. Someone has work open in the model, and a save-as would carry that work into the new document. The user is asked to save or discard it themselves.

5. **Save under a new name before changing a parameter.** The copy comes first, named by the convention of the skill that called the procedure.

6. **Confirm which document is active.** A read-only check, by name, must show that the new document is the active one before the first write. From that point every write lands in the new document. If the check shows that the prior model is still active, the run stops.